Writing a style guide for her team, the lead developer of a PHP plant-identification app has to pick one way of creating the typed objects that wrap base64 image data for Claude. Both forms appear in teammates' branches.

The Anthropic PHP SDK calls these value objects and supports two ways to initialize them. The recommended one is the static `with` constructor, called with named parameters: `Base64ImageSource::with(data: 'U3RhaW5sZXNzIHJvY2tz', ...)`, where the dots stand for the remaining named arguments.

The other is the builder form, which creates an object with `new` and then sets a value through a method:

```php
$source = (new Base64ImageSource())->withData('U3RhaW5sZXNzIHJvY2tz');
```

Since the SDK provides builders too, existing code in that style is valid. For the style guide's default, the static `with` constructor is the choice that matches Anthropic's recommendation for the PHP SDK.